**Q: If I tell Claude up front to audit, baseline and fold in one go, the single-agent-loop check-ins get skipped, don't they?**

They don't. In Anthropic's single-agent-loop skill (anthropics/single-agent-loop-kit), a request that lists several steps does not remove the stops between them. Only the person saying so in plain words does, and even then Claude writes each check-in to `PLAN.md` as it goes.

The other check-in rules are equally firm. A stop means Claude starts no further work in that turn, not even reading for it. One answer covers one stop, so a yes to the spend is not a yes to the verdicts. Surprises, such as a task getting worse or a skipped check, go under the check-in's Found section instead of an end summary. If nobody is there to answer, Claude stops at the check-in.